Claude Opus 5.5 and Claude Opus 5.6 differ from Claude Opus 5 in two ways that a Claude API migration has to account for. First, `output_config.effort`, the setting for thinking depth, defaults to `medium`, whereas Opus 5 defaults to `high`. Second, `thinking={"type": "disabled"}` returns a 400, although Opus 5 accepts it at effort `high` or lower. In the Python SDK, this request keeps the former effort level:

```python
response = client.messages.create(
    model="claude-opus-5-6",
    max_tokens=16000,
    output_config={"effort": "high"},
    messages=[{"role": "user", "content": "Review this plan."}],
)
```